A financial analyst building a budget for overseas hiring wants a rule of thumb: how many employees make it cheaper to open a local company than to pay a provider? The `international-expansion` skill in the employment-legal plugin of Anthropic's claude-for-legal repository will not supply a fixed number. It tells Claude not to hardcode headcount break-even points, markup ranges for an EOR (employer of record, a provider that employs the local hires), setup costs or timelines.

The skill's reason is that these figures vary by country and by provider. Claude is to route such questions to tax/finance and to the EOR provider. The break-even point appears as a drafted question for the CFO and tax counsel, asking at what headcount entity setup becomes more cost-effective than an EOR. The analyst gets the actual figures from those parties.